**Agent-based hooks in Claude Code**

An agent hook is a Claude Code hook declared with `type: "agent"`. Hooks are handlers that Claude Code runs at specific points in its lifecycle, and this kind spawns a subagent that can read files, search code and use other tools to verify a condition before it returns a decision. That sets it apart from a prompt hook (`type: "prompt"`), which makes a single LLM call. Agent hooks are experimental, so their behavior and configuration may change in future releases. For production workflows, command hooks are the preferred choice.